**Worked example: signed-JWT authentication for a Kubernetes back end using Sign in with Claude**

A team runs its back end on Kubernetes and has created a confidential OAuth app for signing in with Claude, a feature in beta. It wants requests to `auth.claude.com` to be authenticated with a client assertion: a short-lived JWT that an identity provider issues to the back end to show that the request comes from this app.

**Select the issuer.** An engineer opens the app's **Client authentication** tab in the Claude Console and looks at **Identity provider**, the issuer that signs the back end's tokens. The team's issuer isn't listed yet, so she clicks **Register a new issuer**, fills in the form, and clicks **Register**.

**Limit the matching tokens.** Next she enters a **Subject pattern** that the sign-in service's tokens match in their `sub` claim. Claim conditions under **Advanced match options** are the alternative. Since `auth.claude.com` accepts any token from this provider that matches, she writes the pattern as narrowly as the back end allows, so that tokens for unrelated workloads don't match.

**Save and read the audience.** Clicking **Save** makes the tab display the **Expected audience**.

**Issue the assertions.** She configures the provider so that each assertion has exactly that value in its `aud` claim. She also picks a short lifetime that fits within the issuer's maximum, which is 1 hour by default. The reason is practical: someone who intercepts an assertion can use it until it expires.

The same sequence applies when AWS or Google Cloud is the issuer. A different OpenID Connect (OIDC) provider can serve as a federation issuer as well, provided that it lets you set the audience of the JWT.